The `single-agent-loop` skill in Anthropic's single-agent-loop-kit repository warns that any edit to the main agent's prompt or tool list reaches every task. It gives two reasons: each sentence and each tool definition is paid for on every call, and each can change how unrelated tasks are routed. Claude is therefore told to keep such edits as small as the change allows and to say in `change.md` exactly what was edited there.